One Claude app takes nothing but a prompt string, while another runs an agent whose environment comes from a docker image and so needs a path to that image. Still others expect a PDF, a user profile or a conversation prefix next to the prompt. No single schema should be forced across these. Find out what the app's entry point actually consumes, and let that decide the contents of each eval case.